Arjun juggles several AI coding sessions for a ticketing platform and tracks which is which in a scratch file. He would like each session to carry a label of its own, especially this morning's rewrite of the login code.

Claude Code offers two ways for a session to get a name. The first is automatic: after plan mode, Claude names the session based on what the user is working on. Plan mode is the mode for refining an approach before implementation, and **Shift+Tab** cycles into it.

The second is to set the name upfront with the `--name` flag when launching from the CLI:

```
claude --name "auth-refactor"
```

Arjun already knows what to call the login rewrite, so he uses the flag. For other tasks that he starts in plan mode, he lets Claude supply the name.